**What your own EFS encryption key leaves uncovered**

A platform's own encryption key for Enterprise Frontier Safeguards (EFS, in beta) on Claude models on Google Cloud controls access to records, meaning encrypted copies of prompts and responses. It doesn't protect the other two kinds of content in the Cloud Storage bucket: the readable text copies of flagged prompts and responses, and the Safety Cases that the platform reviews. Those use the bucket's own encryption.